**Q: New admin here. I heard a broken managed policy can stop Claude Code from starting. Will a missing or blank `managed-settings.json` lock my developers out?**

Neither will. Claude Code does refuse to start when certain managed sources are present but unparseable as a JSON object, yet three states are exempt from that refusal. An absent file, profile or registry value doesn't count as a failure, and Claude Code runs without that source. An empty managed settings file is read as `{}`. Finally, a malformed value in the HKCU registry key, the one users can write to, never blocks launch; Claude Code reports it as a notice in `/status` and `claude doctor`.